A task that needs both documents on a computer and information from websites relies on two connections in Claude Cowork. When the task begins in the Claude Desktop app, local file access runs through that app, and it holds while the app stays open. Web access runs through Claude in Chrome, which is what lets Claude connect to a site such as FRED and pull live economic figures alongside the local files.